Lena runs a PHP site for a community theater, where Claude drafts event blurbs. Hoping to reach Anthropic's newer API revision, she ran her usual dependency refresh, `composer update`, and found the client library still below version 1.

The command stopped short because `composer update` alone stays within the project's current version constraint, the range of releases that the project allows. To upgrade the Anthropic PHP SDK to 1.0.0, she runs this instead:

```bash
composer require "anthropic-ai/sdk"
```

Version 1.0.0 of `anthropic-ai/sdk` is the first to use Claude API version `2026-10-21`. An Anthropic SDK sends requests with the API version that was current when its major version was released, so Lena's site switches over when the package reaches 1.0.0. Before deploying, she updates her code for the breaking changes in `2026-10-21`, makes the edits that the new SDK version needs, and tests the result.